**Grouping plugin usage by `rbac_group_id`**

`group_by[]=rbac_group_id` breaks plugin usage out per RBAC group on the Claude API endpoint `GET /v1/organizations/analytics/plugins`. A user is attributed to every group they held at any point during each covered UTC day. The grouped rows are therefore not an exclusive partition, and adding them together can give a figure above the organization-level total.

```
GET /v1/organizations/analytics/plugins?date=2026-03-02&group_by[]=rbac_group_id
```